Ben's console program, a Zoom meeting bot for his podcast studio, sends its login request and then sits silently. No success message appears, no error appears, and he has been waiting for ten minutes.

The Windows authentication guide in the Zoom plugin (Anthropic's knowledge-work-plugins repository) describes this symptom as waiting forever with no callback received. It names a missing Windows message loop as the most common cause. After `SDKAuth`, the app must process Windows messages for Zoom Windows SDK callbacks such as `onAuthenticationReturn` to arrive, so the wait loop has to run this repeatedly:

```cpp
MSG msg;
while (PeekMessage(&msg, NULL, 0, 0, PM_REMOVE)) {
    TranslateMessage(&msg);
    DispatchMessage(&msg);
}
```

Ben should look for that code first. If it is already there, the guide lists two other causes: network or firewall blocking, and an invalid format for the JWT (JSON Web Token) used to authenticate.